One short number paired with one plain-English sentence makes up each finding in a Claude Code usage report. The number can be a percentage, a count or a multiplier such as `12×`, and it goes in the `.fig` div. The sentence names a project, skill or prompt, puts that subject in `<b>` tags, and goes in the `.txt` div:

```html
<div class="take bad"><div class="fig">41.2%</div><div class="txt"><b>cc-monitor</b> consumed 41% of the week across just 3 sessions</div></div>
```

This exact markup is prescribed by Anthropic's session-report skill.